More reasoning per action in a Claude computer use agent comes at a price: additional output tokens, longer latency, and greater cost. Developers manage that trade-off under adaptive thinking, where Claude chooses how much to reason before acting, by picking a depth setting. As Anthropic described it in its computer and browser use best practices article of May 13, 2026, that setting is the effort level, with options low, medium, high and max, plus xhigh when using Claude Opus 4.7.